**Opening, attaching, or copying an artifact from the terminal**

Three common needs each map to a key once you've selected an artifact (a live page on claude.ai) in Claude Code's `/artifacts` list. To put its link on your clipboard, press `c`. To view the page in a browser, press `o`. To attach an artifact that the current session doesn't have yet, press `Enter`. That same `Enter` key opens the page in the browser instead when the artifact is attached to the session already.